The security policy of anthropics/claude-tag-plugins, Anthropic's GitHub repository of plugins for @claude, states the company's position in these words: "The security of our systems and user data is Anthropic's top priority." It goes on to say that Anthropic appreciates the work of security researchers who act in good faith in identifying and reporting potential vulnerabilities.